**Q: Can I work out which workspaces a Claude API key reaches by looking at whose key it is? I'm reading key objects from the Admin API.**

Read the reach from its own field. An API key returned by the Admin API carries two separate descriptions: `principal` is the identity that the key acts as, and `scope` is where the key can work.

`scope` takes one of two shapes:

```json
{"type": "workspace", "workspace_id": "wrkspc_..."}
```

```json
{"type": "organization"}
```

The first is a key scoped to one workspace, which `workspace_id` names. The second is a key scoped to the organization, which can work in several workspaces. When listing keys with the Python SDK's `client.organization.api_keys.list`, leave out the `workspace_id` filter if you want organization-scoped keys included, since any such filter excludes them.